**Three shapes of review in the proposal-builder skill**

The output template of proposal-builder, a skill in Anthropic's Small Business plugin, describes a standard owner's review and two variations. The review is the message an owner sees before a proposal is sent. All three versions put the bold price directly under the heading, in line with the rule to lead with the number, which is what the owner opens the message to see. The amounts below come from the template's made-up examples.

| | Standard proposal | Open price line | RFP response |
|---|---|---|---|
| When it applies | Every line is priced | One line has no comparable past job and nothing in the rate card | The owner is responding to an RFP (request for proposal) |
| Example total | USD 18,650 | USD 12,400 + controls integration | USD 84,000/yr |
| What follows the total | The "Based on" line | The blank line item | A compliance check |

**Standard.** The order is a heading in the form "Proposal — <customer>, <job in four words>", the total with one line on how it was priced, a "Based on" line of comparables with dates and amounts, "Open assumptions", "Worth knowing before you send", the DOCX and PDF, and a send question.

**Open line.** The proposal is shown as complete except for the gap. The line stays blank, the total is written as the priced amount plus the open item, and the owner is asked for that single number.

**RFP.** Compliance leads, because, in the template's words, "a perfect price on a non-compliant submission loses." The example checks insurance, license, references and prevailing wage, then records the due date, the submission method and the page limit.